**`onBreakoutRoomChange` (Zoom Apps SDK)**

`onBreakoutRoomChange` is a meeting event in the Zoom Apps SDK that fires when the user moves between breakout rooms. The events reference in the partner-built Zoom plugin for Claude gives its handler one job, written as a code comment: fetch the meeting UUID and the state again for the new room.

```javascript
zoomSdk.addEventListener('onBreakoutRoomChange', (event) => {
  // Re-fetch meeting UUID and state for new room
});
```